**Once SciSpace has found papers for me in Claude, how do I compare them on method and findings?**

You build an evidence table. SciSpace for Claude adds AI-generated columns to the search results you already have, and those columns let you compare the studies side by side. The examples that its marketplace listing gives are methods used, population and sample, results, findings, limitations, datasets, research gaps and future research. A request the listing suggests for this step is "Add columns for methods, population sample and findings." The content of these columns is AI-generated, and each SciSpace result links back to the original paper so that you can verify it.